**Quick one: which ID does a Claude Managed Agents session need so Anthropic knows how to configure its container?**

That is the `environment_id`, and creating a session requires it. An environment is the configuration that the session's container is built from, so it has to exist before the session does. You create it first, then pass its ID as `environment_id` when you create the session. With the TypeScript SDK, which adds the `managed-agents-2026-04-01` beta header automatically, creating one looks like this:

```ts
const env = await client.beta.environments.create({
  name: "my_env",
  config: {
    type: "cloud",
    networking: { type: "limited", allow_package_managers: true, allow_mcp_servers: true },
  },
});
```

Environments are reusable, so one environment can serve many sessions.